**Does `inferenceModels` take only strings, or can I attach settings to a model?**

Both forms work. In Claude Desktop on third-party (3P), each entry of `inferenceModels`, the list of models that the picker offers, is either a model ID string or an object. In an object, `name` holds the model ID and every other field is optional:

```json
{
  "inferenceModels": [
    "us.anthropic.claude-sonnet-5",
    { "name": "my-gateway-alias", "labelOverride": "Team model" }
  ]
}
```

Five optional fields change how the picker shows the model. `labelOverride` sets a display name, `supports1m` adds a 1M context entry (only for deployments that accept 1M-token requests), `prefer1m` with `supports1m` shows one entry that uses 1M, `behavesAs` names the Claude model behind an unidentified ID, and `supportsFastMode` allows fast mode in Code sessions.